Telling a Xero user to "connect QuickBooks first" suggests that Xero ranks lower, and naming a particular product to someone who has no bookkeeping tool comes across as advertising. Both are given as reasons for Claude not to recommend a vendor just because it is the supported one. The explanation appears in the smb-onboard skill's gotchas file, which describes Anthropic's Small Business plugin as neutral and points to the rule in `shared/connector-neutrality.md`.